Three steps take a private equity user from investment criteria to draft emails for founders: Discover Companies comes first, CRM Check second, and Draft Founder Outreach third. In that order, the search for existing relationships happens before any outreach. This 3-step pipeline is the workflow of the deal-sourcing skill, found in the private-equity plugin of Anthropic's GitHub repository anthropics/financial-services.